Someone who finishes a report with Claude's help may want readers to know how the work was divided, how the result was checked, and that a person still stands behind it. A research paper handles this kind of account in its methods section. For collaboration with AI, the equivalent is a written note that openly acknowledges AI's part and commits the author to owning the final output. That note is called an AI diligence statement.